A contractor named Elena runs a Claude Code project for a client's storefront. One task depends on the client's design-tokens repository, and she plans to let Claude fetch it on demand, assuming that a temporary addition needs less setup than a permanent one.

It needs the same setup. In Claude Code Projects, which is in public beta, a cloud thread (the cloud session that handles one task) can add a repository to itself, but that repository must meet the prerequisites of a project repository:

- The Claude GitHub App is installed on it.
- The user's GitHub account has push access to it.

Before sending the task, Elena should therefore confirm that the Claude GitHub App is installed on the design-tokens repository and that her own GitHub account can push to it.